Custom visuals in Claude are interactive once they appear in a response. The user can click buttons in the visual, adjust its sliders, and expand it to full screen, and can keep asking follow-up questions about it. These inline diagrams and charts are a beta feature available to all Claude users on web and desktop, in both chat and Cowork.